A recruiting-software company splits its Claude workloads on Amazon Bedrock's `bedrock-mantle` endpoint into projects. An engineer changed the account-wide storage setting so that models which store requests or responses are blocked, yet one project still has the setting that someone gave it months ago.

On `bedrock-mantle`, a data retention mode set on a project overrides the mode of the account. Setting the account to `none`, a step in offering zero data retention (ZDR) to eligible end customers, therefore doesn't reach a project that has its own mode. The engineer goes through the projects and changes every one with its own mode to `none`.

This work is done only in accounts that have ZDR. A project that serves Claude Fable keeps its mode, because `none` can block Claude Fable. For a project set up for Enterprise Frontier Safeguards, she asks her Anthropic account team before changing anything.